**Choosing a classic scope for Zoom groups**

Viewing groups, managing groups and managing a sub account's groups map to three different classic OAuth scopes in Zoom. For viewing alone, the scope is `group:read:admin`, described as "View groups". For viewing plus management, it is `group:write:admin`, described as "View and manage groups". Where the groups belong to a sub account, the description "View and manage sub account's groups" identifies `group:master`. The Zoom plugin for Claude lists these three under Group in `classic-scopes.md`.